**Conversation: shortcuts proposed for a multi-cluster Claude API rollout**

Two engineers discuss Workload Identity Federation (WIF), through which pods in self-managed Kubernetes clusters exchange a projected service account token for an Anthropic access token.

**Mara:** To save effort I'd write one federation rule with `subject_prefix` set to `system:serviceaccount:*` and no audience.

**Tomás:** That subject covers every service account in the cluster, so any pod could get a federated Anthropic token. With no `audience` matcher, the rule would even take default-audience tokens, and all pods already have those projected.

**Mara:** How do we get those rejected?

**Tomás:** Require an audience on the rule and use the same string in the pod's `serviceAccountToken` projection. The rule would contain:

```json
"match": {
  "subject_prefix": "system:serviceaccount:inference:inference-worker",
  "audience": "https://api.anthropic.com"
}
```

The projection then says `audience: https://api.anthropic.com`.

**Mara:** Our three clusters all report `https://kubernetes.default.svc.cluster.local`, and we paste their JWKS signing-key sets in `inline` mode. Is one issuer enough for all three?

**Tomás:** Make three. When clusters share an issuer URL, each one's JWKS is registered as its own federation issuer, and a rule is bound only to the issuer of its cluster.

**Mara:** We project the token with `expirationSeconds: 600`. Should I write a loop that reloads it and renews the access token?

**Tomás:** That's one shortcut you can take: skip the loop. Once the WIF environment variables are in the pod spec, the Anthropic SDK renews the access token by itself, and each exchange starts with a new read of the file at `ANTHROPIC_IDENTITY_TOKEN_FILE`.